Every month end, a controller follows the same chain from a checklist taped to his monitor: pull the actuals, build the variance table, draft the board memo. When someone covers for him, a step gets done differently.

His work fits one of the two shapes a Claude Cowork plugin can take, the end-to-end process. A plugin is a packaged set of skills, and a skill is one playbook. When work has many sequential steps, the skills for each step are packaged together so that the whole process runs as one.

A monthly-close plugin for him could hold three separate skills, one for pulling the actuals, one for the variance table and one for the board memo, each a step in the larger workflow. Anyone on the team who installs it gets the entire process done his way.